**An extra signature appears beside the familiar one**

A checkpoint from the Compliance API's beta Access Transparency transparency log may show a signature from a key the verifier has never seen while the current key is still signing. Anthropic can add a signing key in this way, and `log_keys` includes it after its signing begins. A verifier that downloads the key set each run needs no special trigger. One that keeps keys locally treats the unknown `key_hash` (the 4 bytes that select a key) as its cue to re-read `GET /v1/compliance/transparency_log/keys`.